**Q: I think I qualify for the next role in the MCP project, but putting my own name forward feels rude. Should I wait for someone to notice me?**

You don't need to wait. SEP-2148, the Model Context Protocol's Contributor Ladder created 2026-01-15, offers two paths: you self-nominate when you believe you meet the requirements, or a sponsor who has observed your contributions nominates you. The two are equally valid, and self-nomination is encouraged and preferred because it shows initiative and self-awareness of your contribution scope.

Nominating yourself does not remove the sponsorship requirement, though. You still have to secure the sponsors that the role requires, and they confirm their support in the nomination issue.